**The Resume label and who may use it after risk detection**

In the console of a self-hosted Claude Managed Agents server, **Resume** means unpausing an agent: lifting the pause that interrupted its running sessions and refused new work. When the pause is automatic, meaning that risk detection set it, lifting it is reserved for an administrator. Even an administrator's unpause may be short-lived, since the next risk detection check can put the agent back on pause.